**Q: Our first stage had a pile of PRs and they've all merged. I gather the project-artifact page folds them into a single line instead of listing each one. Is that correct?**

Yes. When every PR in a stage (the X in the skill's X.Y numbering) has merged, the project-artifact skill shows one summary row reading "N PRs, all merged" rather than a row per PR. The done rows on the page come from a query for recently merged pull requests, which is `gh pr list` with these options:

```bash
--state merged --json number,title,url,mergedAt --limit 40
```

The collapse applies to a stage that is fully merged.